Nadia, a QA tester, automates a checkout walkthrough with browser actions and worries that turning on faster tool execution will skip her approval prompts or click ahead after an error. In the Anthropic Python SDK's tool runner (`client.beta.messages.tool_runner()`), `run_tools_eagerly=True` with `stream=True` runs tools while the reply streams. That includes toolset calls, such as a browser or computer action. The toolset's `confirm` is still asked before each such call runs, so her prompt remains.

Two further rules keep the steps in sequence. Once a toolset's call is held, which she does with `runner.defer_tool_call()`, that toolset's later calls in the same reply wait with it until her loop body ends. Once one of the toolset's calls fails, its later calls in the reply are not run at all.